**A newsletter link that everyone clicks at once**

When a gardening retailer emails its spring newsletter, about 750 readers open the planting-plan assistant within the first minute. The backend starts a fresh conversation for each reader the moment the page loads, and the developer wants to know whether that burst fits.

It does not fit in one minute. The assistant is built on Claude Managed Agents (beta), where starting a conversation means creating a session, the stateful resource that holds its transcript. Create endpoints, such as those for agents, sessions, and environments, are limited to 300 requests per minute for each organization. At that rate, 750 new sessions take two and a half minutes.

The developer can send the email in waves, or wait to create a session until a reader types a first question. Organization-level spend limits and usage-tier rate limits also apply.